Black backgrounds in Word table cells are caused by `ShadingType.SOLID`, according to the DOCX Library Tutorial in Anthropic's resume-generator demo (claude-agent-sdk-demos), which lists this among its critical issues and common mistakes for the `docx` library. Its instruction is never to use that type for cell shading. A header cell with the fill color `D5E8F0` takes `ShadingType.CLEAR` instead:

```javascript
new TableCell({
  shading: { fill: "D5E8F0", type: ShadingType.CLEAR },
  children: [new Paragraph({ children: [new TextRun({ text: "Header", bold: true, size: 22 })] })]
})
```